A hospitality group is swapping the directory that syncs its staff groups into Claude. Marcus, the identity administrator, plans to recreate groups with the same names and expects each team's Claude Code policy to follow along.

He needs an extra step in the migration plan. On an Enterprise plan, group configurations in Claude Code server-managed settings can be assigned to groups synced from an identity provider through SCIM. When the organization replaces its SCIM directory, the configurations for the old directory's groups don't carry over to the new directory's groups.

An Owner or Primary Owner has to add them again. Under **Organization settings > Claude Code > Managed settings** on claude.ai, that person clicks **Add configuration**, picks the new group, edits the configuration and saves it. Searching for a member under **Check effective settings** then shows which configuration that member would receive.